The unified HIPAA configuration is an organization setting available on Claude Enterprise plans. It is meant for organizations that handle protected health information (PHI) and have signed a Business Associate Agreement (BAA) with Anthropic. Its scope includes chat, Claude Code (local mode), Cowork (local mode), unified Claude, Claude Code cloud sessions, scheduled tasks that run in the cloud, and Remote Control. "(local mode)" refers to a local session as opposed to a cloud session. The setting also restricts features within these products.